**Q: Someone told me Claude Fable 5.2 always costs more per coding task than Claude Fable 5.1. True?**

It depends on the effort level. Anthropic compared them on 463 of the 478 problems in its SWE-bench Pro subset, the ones whose reference solutions also pass with no network access. Scores on this subset are not comparable to the public leaderboard.

| Model and effort | Solved | Cost per solved task |
| --- | --- | --- |
| Fable 5.1, default (`high`) | 92.4% | $1.17 USD |
| Fable 5.2, `high` | 96.3% | $1.39 USD |
| Fable 5.2, `low` | 94.6% | $0.39 USD |

At `high`, Fable 5.2 cost more and solved more. At `low`, it still solved more tasks than Fable 5.1 at its default, for about a third of the cost. Check Fable 5.2's data retention requirements before trying it.